# Briefing for Gateway and Cloud Provider Administrators: Claude Code 2.1.314

This briefing covers four changes in Claude Code version 2.1.314 that affect organizations using the Claude apps gateway, a cloud provider, or restricted model lists.

**Routing by group.** Upstreams on the Claude apps gateway, meaning the destinations it sends developers to, gained an optional `groups` list. When the list is present, only developers who belong to the listed IdP (identity provider) groups are sent to that upstream. The limit applies during failover as well.

**Guardrail logging.** Bedrock upstreams on the gateway gained `guardrail_trace`. It logs which Amazon Bedrock guardrail filter fired on a request. The text that matched the filter is left out of the log.

**Flagged requests.** Some configurations narrow the models on offer: `ANTHROPIC_DEFAULT_OPUS_MODEL`, `availableModels` or `deniedModels` can leave only an older Opus model, or no Opus model at all. In that situation a flagged request now retries on another model, where it would have ended in a refusal.

**Idle compaction.** This feature summarizes a large conversation that has been left idle. Version 2.1.314 extended it to Bedrock, Vertex, Foundry and LLM gateways, on the condition that the one-hour prompt cache is on. It also runs now for subscribers who have telemetry turned off.

The first two items are additions to an upstream's configuration. The last two are changes in Claude Code's behavior that take effect under the conditions stated above.